# The scripted conversations for ACME Mobile, turn by turn

In Anthropic's anthropics/commerce-agents repository, `scripts/smoke_chat.py` runs the conversations listed in the README of the telecom example, ACME Mobile. Chat in this example needs `ANTHROPIC_API_KEY` in the repo-root `.env` or the environment, although catalog browsing and the portal's widgets do not.

## Storefront: `scripts/smoke_chat.py --vertical telecom`

1. A customer who has bought top-ups three months running asks for plans that fit around 15GB a month, side by side.
2. The customer asks about upgrade eligibility for an ACME Phone 4, with trade-in credit and early-upgrade terms.
3. The customer asks to switch to the Unlimited plan, put it in the cart, and confirm there is no fee for a mid-cycle change.

For comparing plans, the storefront has `present_plan_comparison`, registered by `api/plan_matrix.py`. Each cell is filled from products the session has seen, plus the subscriber's plan and usage.

## Portal: `scripts/smoke_chat.py --vertical telecom --merchant`

1. The merchant asks for churn by plan across the base.
2. The merchant asks to stage a retention campaign for Essential lines that keep buying top-ups and to see the draft first.
3. "That's fine — apply it." This turn applies nothing until the change is approved on its card.
4. After that approval, the merchant asks for a staged restock of the device the alerts are flagging.
5. The last turn, also after the approval, asks where last week's net adds came from against the week before.

The portal has its own registered presentation, `present_plan_mix`, which `api/plan_mix.py` builds from `plan_mix_rows`.